Q3 2026 is the target date for three planned Model Context Protocol community documents: a Gateway Deployment Patterns Document, Enterprise Auth Requirements meant as input to the Authorization Interest Group, and Healthcare & Compliance Use Cases (PHI, BAA), covering protected health information and business associate agreements. A fourth, the Enterprise Pain Points Catalog, is aimed at Q2 2026. All four appear in the charter of the MCP Enterprise Interest Group as planned discussion outputs, not binding deliverables.